Before agents start changing a codebase, five security and compliance items should be in place. One is an approved path for Claude Code to access a model with source code. Another is least privilege for the workflow, meaning no production credentials and write access limited to modernization branches. The remaining three are scrubbing or masking secrets and PII from the modernization branch, checking new dependencies for licenses and vulnerabilities, and linking each PR to an agent transcript and evidence that the correctness certificate was met. Jonah Ezekiel and Lexie Tonelli give this list in Anthropic's September 23, 2026 article "How to prepare for AI-driven code modernization projects."